Staging and production live in different Microsoft Entra tenants at a company that makes a quiz generator for teachers. Production already reaches the Claude API through an Azure managed identity, and the developer hopes staging can reuse that registration.

It can't. In Anthropic's Workload Identity Federation, a federation issuer points at an issuer URL containing the tenant ID, so every Entra tenant that is federated needs its own issuer record. For staging, with v2.0 tokens, she adds a second one:

```json
{
  "name": "azure-staging-tenant",
  "issuer_url": "https://login.microsoftonline.com/<TENANT_ID>/v2.0",
  "jwks": { "type": "discovery" },
  "max_jwt_lifetime_seconds": 86400
}
```

Here `<TENANT_ID>` is the staging tenant's ID. Both records use discovery mode for `jwks`, because Entra publishes an OpenID Connect (OIDC) discovery document at the tenant-specific URL. Managed identity workloads need the `86400` lifetime on each issuer, which keeps a leaked Entra token exchangeable for longer.